# Line-by-line commentary: a Python upload script for the Plugins API

The script below uses the Anthropic Python SDK to add a version to a Claude Enterprise plugin. It assumes an Enterprise Admin API key that can read plugins and holds `write:plugins`, and an organization-owned plugin in a `manual` marketplace.

```python
client = anthropic.Anthropic()
plugin_id = "plugin_01Hq3vX8kZcN2mB7pR4tY9wL"

before = client.organization.plugins.retrieve(plugin_id).latest_version_id

with open("dist/sales-toolkit.zip", "rb") as archive:
    version = client.organization.plugins.versions.create(
        plugin_id,
        files=[archive],
        release_notes="Adds the call-prep command.",
    )

print(f"id: {version.id}")
print(f"manifest_version: {version.manifest_version}")
```

**`before`.** This captures `latest_version_id` while the upload is still ahead. You need it to determine whether a failed upload was stored. A `503 registration_pending` means the version was stored with its registration incomplete, and after any other `5xx` the version might exist.

**`open(..., "rb")` and `create`.** The archive is opened in binary mode and passed in a list as `files`. The plugin ID goes first, as a positional argument.

**`release_notes`.** The text is kept on the version as supplied and shows in claude.ai's version history. The version also records its uploader in `created_by`, for example `{"type": "api_actor", "api_key_id": "apikey_..."}`.

**The returned object.** Besides `id`, it has `display_name`, `description`, `manifest_version`, `content_scan`, `components` and `reach`. A plugin carries fields of those names for its served version (the one members receive), whereas here they describe the version just uploaded.

**What the script does to members.** If the plugin is unpinned, meaning not held at a chosen version, the new version is normally served the moment it is stored. With content scanning on, members can lose the plugin. The response may also arrive mid-scan, with `content_scan.status` set to `"processing"` and both `assessment` and `reason` set to `null`.